A support agent wants to send a customer a view of the junk transactions that hit their Ethereum wallets in April 2026. The link should carry everything the view needs.

The tres-ledger-link skill, from the TRES Finance plugin for Claude Code, covers this in its validation checklist. When the `activities` filter, which holds uppercase tag IDs, includes `SPAM`, the skill tells Claude to also set the boolean `showSpam=true` so that the link is self-contained. The two parameters appear together in the skill's worked example for Ethereum spam transactions:

```
https://<subdomain>.tres.finance/ledger?fromDate=2026-04-01&toDate=2026-04-30&dateType=Custom%20date&platforms=ethereum&activities=SPAM&showSpam=true
```

The agent does not have to ask for `showSpam` separately, because the check applies to every TRES Finance ledger URL whose `activities` value contains `SPAM`. The tag is written `SPAM`, not `Spam`.